Hana, who administers developer tooling for a small agency, has Claude Code sessions running with no terminal connected. In one of them, a setup command that needs a person at the keyboard gets run, and she wants to notice that and finish the job.

Agent view, the research-preview screen opened with `claude agents`, surfaces this. In Claude Code v2.1.216, running `/install-github-app` or the `/mcp` settings list in a background session with nobody attached began placing that session under `Needs input`, with a row naming the command. Hana attaches to the row, which enters the full conversation, and runs the same command again to continue. On versions v2.1.208 through v2.1.215 she would have seen something else: those releases refused the two commands outright when nobody was attached.